Q: I'm new to IT admin work and not much of a programmer. If we used Serval, how would I actually set up an automation? Do I have to write it from scratch?

A: You would not start from a blank file. Serval, the service management platform listed on Claude Marketplace, includes an AI agent called Catalyst, which is powered by Claude. As an admin, you describe the automation you need in plain language, and Catalyst drafts a code-based workflow from that description. The draft then comes to you to review and publish. That review step matters, because Serval's help desk agent uses only workflows that admins have approved and published when it resolves employee requests. This account of Catalyst comes from Serval's own listing.